**Q: If I pass my own `github_token` to Claude Code Action, it overrides the app's token, correct? And where do the Anthropic keys fit in?**

Correct. For GitHub authentication, Claude Code Action (anthropics/claude-code-action) gives priority to a user-provided `github_token` input. Without one, it uses its default, the GitHub App OIDC token. The code that sets up the token lives in `src/github/token.ts`.

The other two credentials are not part of that ordering. The `claude_code_oauth_token` and `anthropic_api_key` inputs authenticate to the Claude API. They are not GitHub credentials, so they play no part in choosing which token the action uses for GitHub.